Apache 2.0 replaced MIT as the license in a set of major releases from Anthropic, and the API version that a client sends has no effect on that move. The releases concerned are Python SDK 2.0.0, TypeScript SDK 1.0.0, C# SDK 13.0.0, Go SDK 2.0.0, Java SDK 3.0.0, PHP SDK 1.0.0, Ruby SDK 2.0.0 and ant CLI 2.0.0. These are the new major client SDK and command-line versions that accompanied API version 2026-10-21.